**A team ran into its Claude Enterprise spend cap and asked for more. Surely the only options are to approve it or block their work?**

There is a third option: look at what produced the spend and change a setting. Claude Academy illustrates this with an example company, Pluto, which uses a mid-range organization default model and reviews the analytics dashboard monthly. In its second month, Pluto's Platform group reached its cap and requested an increase. The review found that the most capable model, running routine pull-request summaries, accounted for most of the spend. Pluto kept the cap as it was and lowered the default model on the Engineering role that Platform's members hold. The following month, Platform did the same amount of work and stayed under its cap.